**Q: Hi, I'm pretty new to Claude Code. Auto mode blocked something I actually wanted, and Claude just stopped without doing it. Can I say "go ahead" somehow?**

Yes. Claude Code 2.1.347 added a prompt that lets you allow an action that auto mode blocked. The prompt is shown when Claude stops without that action. When the blocked action is a command in the terminal, two key sequences answer it:

- `ctrl+x y` always allows the command.
- `ctrl+x o` allows it once.

Use `ctrl+x o` when you want to approve only this one run, and `ctrl+x y` when the command should be allowed from then on.